**Claude Tag and the Claude Tag API, defined**

Claude Tag belongs to claude.ai. It has no tie to the Claude Console, and it is equally separate from Claude Platform organizations, Claude Platform workspaces and API usage. Its programmatic interface, the Claude Tag API, manages Claude Tag in Slack. That API is in beta, and Claude Enterprise organizations are the only ones that can use it. Some Claude Tag tasks, such as connecting a Slack workspace, are outside the API and stay in claude.ai.